**Decision guide: before calling a Zoom Windows Meeting SDK controller**

In the Zoom Windows Meeting SDK, each meeting feature is used through a controller obtained from the meeting service object. These questions, based on the SDK architecture guide in the Zoom plugin of anthropics/knowledge-work-plugins, settle what to call and when.

**Did the getter return a controller?** A call of the form `meetingService->Get[Feature]Controller()` can return `nullptr`, since the controller might not be available. Check the pointer first.

**Should the program be told about events?** If so, register a listener, a class derived from the feature's event interface, with `controller->SetEvent(new YourListener())`. For screen sharing, where `ShareEventListener` derives from `IMeetingShareCtrlEvent`, the guide writes:

```cpp
IMeetingShareController* shareCtrl = meetingService->GetMeetingShareController();
shareCtrl->SetEvent(new ShareEventListener());
```

**Is the goal to change something or to learn something?** To change state, call an action. To read information, call a query.

```cpp
// Actions
audioCtrl->MuteAudio(userId, true);
chatCtrl->SendChatTo(L"user", L"hello");

// Queries
bool isMuted = audioCtrl->IsAudioMuted(userId);
bool isHost = participantsCtrl->IsHost(userId);
```

**Is the feature open to this app?** Availability differs by SDK app type, and certain features demand specific permissions. Recording is the guide's example, as it requires a special SDK app type. First confirm that `GetMeetingRecordingController()` returned an `IMeetingRecordingController`, then call `CanStartRawRecording()`:

- If the result is `SDKERR_SUCCESS`, go ahead with `StartRawRecording()`.
- With any other result, do not start. Recording is unavailable, because of a wrong app type or insufficient permissions.